**Capping effort on a catalog cleanup that runs for days**

A library consortium's agent repairs duplicate catalog records in a Claude message thread (beta header `message-threads-2026-08-12`), with the threshold compaction edit `compact_20260112` summarizing history at a token trigger. The team also wants task budgets and considers adding the `task-budgets-2026-03-13` beta header.

Leave that header off any thread that uses this edit. With it, the `compaction` block might contain a value in `encrypted_content`. The thread procedure puts that block into a create request to start a new thread, and the API serves a create request with such a block but doesn't store it. The agent would get a response with no stored thread behind it.

The team has two workable setups. They can keep the thread and compaction without the task budgets header, or, if task budgets are required, send the conversation without `thread`.